Files inside `~/Library/Containers` or `~/Library/Group Containers` do not turn up when Claude Code on macOS searches from a higher folder, such as the home directory. That skipping arrived on November 30, 2026 with Claude Code 2.1.333. It covers Claude's `find` and `grep`, and it also covers the Grep and Glob tools in the Code tab of the desktop app.